A catering company's menu costing tool has two code paths on Claude Opus 5. One asks for quick dish names with reasoning switched off, and the other prices a full banquet on default settings. The developer is listing what to check before moving to Claude Opus 5.6.

Each path meets one change, and both changes apply equally to Claude Opus 5.5.

The banquet path never sets an effort, so it runs at the model's default. That default is `high` on Claude Opus 5 and `medium` on Opus 5.5 and Opus 5.6. To stay at `high`, the request sets the effort in `outputConfig:` explicitly.

The dish-name path sends `thinking: ['type' => 'disabled']` through the Anthropic PHP SDK. Opus 5 rejects that value only at `xhigh` and `max`, while Opus 5.5 and Opus 5.6 answer with a 400 at every effort. The argument has to be removed, and effort then controls the depth.